A developer at a bike-rental service tries to sync her Claude Managed Agents files, and the command refuses the nightly fleet-report deployment. She asks around, and nobody on the team has edited it.

An outdated Anthropic CLI can explain this. Some older versions of `ant` read the `async_tools` field in the deployment's API response as an edit, so `ant apply` refuses a deployment that nobody changed. The fix is to update `ant` to 2.18.0 or later, the version this file-based workflow needs.

```sh
ant --version
curl -fsSL https://platform.claude.com/install/ant.sh | sh
```

Running the install script again upgrades to the latest release on Linux, WSL and macOS. She then repeats `ant apply`. From 2.18.0 a different refusal exists: a deployment that was paused or unpaused since its last apply is refused.